A product manager at a furniture retailer is about to review how her team's shopping assistant gets product cards onto the screen, and she wants Claude Code to know the reference approach while it helps. The commerce-ui-tools skill covers this. It belongs to the commerce-builder Claude Code plugin, in the GitHub repository anthropics/commerce-agents, and describes the reference presentation-tool contract: server-side enrichment, suggestion chips, the event stream, progressive rendering, the built-in components of the shopping and merchant roles, and adding a vertical component.

Skills in commerce-builder load when a conversation matches their description. This one is meant to load when someone is building or reviewing how a commerce agent's output reaches a frontend. She installs the plugin with:

```bash
claude plugin marketplace add anthropics/commerce-agents
claude plugin install commerce-builder@claude-commerce-agents
```